Managing enterprise content and making a good slide are separate problems in the view of one Box product manager. He places Box's strength in how such content is managed, governed and put to work, and he describes the intelligence needed for a good slide as "a different problem, and it's one Anthropic has already solved." The speaker is Darryl Sladden, Box's Staff Product Manager for AI, quoted in Anthropic's case study on document creation in the Box Agent.